**Q: Grouped by user, the managed-auth fields for a connector are filled in. Grouped by product for the same day, they're null. Why might that be?**

Mint events are one explanation. In Get Connector Usage (`GET /v1/organizations/analytics/connectors`, beta Claude API, Claude Enterprise plan, `read:analytics` scope), a managed-token mint event is a managed credential being provisioned for a user's use of a connector. These events carry user attribution but not surface attribution. On `user_id` and `rbac_group_id` cuts they count as observed auth activity, attributed to the user the credential was provisioned for. On any cut that references `product`, through `group_by[]` or `filter[]`, they never count. A day with only mint events can therefore populate `managed_auth_distinct_user_count` and `individual_auth_distinct_user_count` on a user cut and leave them null on a product cut.